A finance systems administrator at a hotel group needs one Celigo export to read from SQL Server and an import to write into Snowflake. She knows the two databases differ in syntax, and the queries also need values filled in through Celigo's templating.

The Celigo plugin for Claude offers the `/celigo-sql` command for this work. It writes SQL for a Celigo RDBMS (relational database) export or import with the right dialect and Handlebars, the template expressions that Celigo allows in SQL. The databases it lists are Snowflake, SQL Server, Postgres, MySQL, Oracle, and BigQuery. Both of her systems are on that list, so she can use the command once for the SQL Server export and again for the Snowflake import, naming the database each time.